Editing a version's number for a graded metric and seeing no change in the hillclimb report is expected when that metric is present in `examples[].results`. The UI works such metrics out from the rows themselves, so the supplied value is ignored. Only summary-only metrics, those absent from the per-example results, belong in the id-to-number map, which the hillclimb/v2 `state.json` calls `metrics` on the `Variant`, the object for one compared version.